**I heard Claude got some kind of spoken translation feature. What is it, and when did it come out?**

The feature is called live translation, and Anthropic announced it in the Claude changelog on December 17, 2026, under the headline "Claude can now translate conversations out loud." It was released as a beta and is listed as a Voice feature of Claude for individual accounts. The idea is that you and a person who speaks another language share a single phone, and Claude translates out loud for both of you, so each of you hears the conversation in a language you understand. Only one device is needed between the two speakers.